The Playground plugin's skill is invoked by typing `/playground` followed by whatever the user wants to explore. The plugin, listed in the Claude marketplace, then generates an interactive single-file HTML explorer. Its listing suggests four prompts to try: "create a playground for button design styles", "build a SQL query explorer for my users table", "make an interactive concept map for machine learning fundamentals", and "create a diff review tool for my PR changes".